**Quickest sanity check on a blurry whiteboard photo**

*Before I script anything, I want to see whether Claude makes sense of one photo. Is there a UI for that?*

There are two. On claude.ai, upload the photo as you would any file, or drag it from your desktop and drop it into the chat window.

The other is the Playground in the Claude Console, at platform.claude.com/playground. There you add the image directly to any **User** message block.

Neither route requires you to write an API request. Once you move on to a script, the third way to use Claude vision is the API, where the photo is sent as an `image` content block with a base64, URL or Files API `file_id` source. Amazon Bedrock and Claude Models on Google Cloud (Google managed) accept only the base64 kind.